# Troubleshooting: missing data in Claude Tag project tracking

Claude Tag tracks projects from Slack channels. Beyond the channel's own history, it reads outside tools through connections, and the problems below trace back to a connection that the channel lacks.

## First check

Ask Claude in the affected channel:

```text
@Claude what can you access from this channel?
```

An admin can add any connection that the answer shows to be absent.

## Symptom: digests contain no tracker state

**Likely cause:** The channel has no issue-tracking connection, such as Linear, Jira or Asana. That connection is optional, and when it is absent a digest is drawn from channel history only.

**Fix:** Have an admin connect the tracker. Digests then include tracker state.

## Symptom: Claude can't chase a pull request approval

**Likely cause:** The channel has no code connection, such as GitHub. For project tracking in general this connection is optional, and its job is to let Claude check pull request and review state. Code approvals are the exception, since chasing them requires the connection.

**Fix:** Have an admin add the code connection.

## Question: does a scheduled follow-up on a repository need separate setup?

It does not. Scheduled follow-ups on repositories run on the same GitHub connection that code approvals use, and nothing extra has to be configured.

| Connection | Examples | Adds | Required? |
| :- | :- | :- | :- |
| Issue tracking | Linear, Jira, Asana | Tracker state in digests | Optional |
| Code | GitHub | Pull request and review state | Optional, but needed for code approvals |